`Get` and `List` on the beta service `client.Beta.Organization.ClaudeCode.ManagedSettings.RBACGroups` in the Anthropic Go SDK read Claude Code managed settings for RBAC (role-based access control) groups, and their result types differ. `Get` takes a group ID, calls GET /v1/organizations/claude_code/managed_settings/rbac_groups/{rbac_group_id}, and returns `*anthropic.BetaClaudeCodeRBACGroupManagedSettings`. `List` takes no ID, calls GET /v1/organizations/claude_code/managed_settings/rbac_groups, and returns a cursor-paginated page of a summary type.

```go
client.Beta.Organization.ClaudeCode.ManagedSettings.RBACGroups.Get(ctx context.Context, rbacGroupID string, query anthropic.BetaOrganizationClaudeCodeManagedSettingRBACGroupGetParams) (*anthropic.BetaClaudeCodeRBACGroupManagedSettings, error)

client.Beta.Organization.ClaudeCode.ManagedSettings.RBACGroups.List(ctx context.Context, params anthropic.BetaOrganizationClaudeCodeManagedSettingRBACGroupListParams) (*pagination.PageCursor[anthropic.BetaClaudeCodeRBACGroupManagedSettingsSummary], error)
```